**When only `auto` and an instruction remain**

An organization with customer-managed encryption keys has one path to a tool call on Claude Fable 5.2: leave `tool_choice` at `auto`, state explicitly in an instruction what the model should do, and check the tool input in code. Other organizations can go further, by adding `strict: true` to their tools or by switching to JSON outputs. All of these approaches stand in for something Claude Opus 4.8 and Claude Opus 5 allowed and Claude Fable 5.2 rejects, namely forced tool choice with `any` or `tool`.